Server certificate renewal is a job that runs once a day in each install of a Claude Enterprise MCP tunnel stack whose certificate option is the setup token or **Your own CA**. When the current certificate has 30 days or less left, the job signs a replacement with the certificate authority (CA) that belongs to that install. The signing involves no token and no call to an API, and the install's proxy keeps running without a restart. Installs on the **Your own server certificate** option are excluded, and you renew their certificate yourself.